A data engineer at a retailer reaches Claude through Google Cloud (Anthropic managed). She has 20,000 reviews to label, can wait until tomorrow, and is unsure where her project and workspace identifiers belong in the call.

She should create a Message Batch, which processes multiple Messages API requests at once and can take up to 24 hours. On Google Cloud (Anthropic managed), both identifiers go in the URL path, with the location `global` between them:

```bash
curl https://claude.googleapis.com/v1/projects/$ANTHROPIC_GOOGLE_CLOUD_PROJECT/locations/global/workspaces/$ANTHROPIC_GOOGLE_CLOUD_WORKSPACE_ID/invoke/v1/messages/batches \
    -H 'Content-Type: application/json' \
    -H 'anthropic-version: 2026-10-21' \
    -H "Authorization: Bearer $(gcloud auth application-default print-access-token)" \
    -d '{"requests": [{"custom_id": "review-1",
          "params": {"model": "claude-opus-5-5", "max_tokens": 1024,
            "messages": [{"role": "user", "content": "Label this review: great fit."}]}}]}'
```

The usual `/v1/messages/batches` path follows `/invoke` at the end. Each review becomes one entry in `requests` with a `custom_id` unique within the batch.